Shared folders full of screenshots are how a construction firm currently keeps track of what its estimators asked Claude in Cowork and Excel, and the developer who maintains those folders wants a script to replace them. On Claude Platform, the session endpoints of the Compliance API fit this job. They let compliance reviewers list the sessions that users run in Claude apps and agents and then retrieve each session's transcript, and they support eDiscovery (electronic discovery) exports and data loss prevention (DLP) enforcement. The script would call `/v1/compliance/apps/sessions/local` for sessions on users' machines and `/v1/compliance/apps/sessions/remote` for sessions in the cloud, authenticating with a Compliance Access Key that has the `read:compliance_user_data` scope. These endpoints are available only to Claude Enterprise organizations, and coverage of some products is in beta.